Circumstances can change after a Model Context Protocol (MCP) feature has been deprecated. A new Specification Enhancement Proposal (SEP) can then record what changed, supersede the original deprecation SEP, and pass the approval path that deprecation uses. A second deprecation afterward restarts the minimum deprecation window, the period the feature must remain Deprecated, from the revision where that second deprecation takes effect. Bringing the feature back this way is called restoring it to Active.